**Q: I've reviewed plenty of agent-written code, and the hard part is knowing whether it's safe to merge. What does Niteshift give me to check a change?**

Three things come with a verified change on Niteshift, the cloud agent platform powered by Claude: a live preview, a video walkthrough, and passing CI checks. Niteshift offers these so that a team can trust the changes its agents make, a capability it lists under the name "Trust Your Agent's Output." The company's broader claim is that every change is grounded in a fully verifiable system, and that this lets teams merge with confidence. That description, including the word "every," is Niteshift's own account of its platform in the Claude Marketplace.